A chief technology officer is weighing a coding assistant for her company. She wants to hear why adoption took hold somewhere else, and whether the benefit reached people who don't write code.

Shopify's experience with Claude Code speaks to both. Andrew McNamara, Vice-President & Head of Machine Learning at Shopify, said in Anthropic's case study: "Claude Code has transformed how we build internal tools at Shopify." He gave a reason for its heavy use across the company, which was that it integrates directly with Shopify's platform for standing up tools. On the wider effect, he said: "Everyone is way more efficient just from using these models—not just in terms of coding but also content creation, email writing, and countless other use cases." These are McNamara's observations about Shopify's own staff.